**Aren't server-side and client-side fallback for Claude refusals the same thing under two names?**

They share a goal, retrying a refused request on another model, and both are in beta. They differ in where the retry happens and in what you give up.

With server-side fallback, the Claude API performs the retry inside the one request you sent. The limit is on model choice: you can name only permitted models.

With client-side fallback, you use the SDK and turn the behavior on through one setting on the client. The catch is that every retry goes out as another request.

So choose server-side if a single request matters most, and client-side if one client-level setting suits you better. When neither fits because you need custom logic, write your own retry.